**Who wrote that claude.com piece about Asana's agents, and is it a standalone article?**

It belongs to a series. "Agents you can coach: how Asana builds human-agent teams with Claude" appeared on claude.com on September 29, 2026, written by Aleksandra Todorova and Kristen Swanson. It was the third post in Anthropic's series on building human-agent teams, and it drew on a conversation with Arnab Bose, Asana's Chief Product Officer. The first post in the series shared what Anthropic had learned from working with multiplayer AI. The second described how Slack turns workplace conversation into the context that agents need. The Asana post looked at what changes when agents operate on the same platform where teams do their work.